`AnthropicBedrock`, the client for Claude on Amazon Bedrock's `bedrock-runtime` endpoint in Anthropic's Python and TypeScript SDKs, accepts a bearer token in place of AWS credentials. Python names the option `api_key`, and TypeScript names it `apiKey`.

```python
from anthropic import AnthropicBedrock

client = AnthropicBedrock(api_key="your-bearer-token", aws_region="us-west-2")
```

```typescript
import AnthropicBedrock from "@anthropic-ai/bedrock-sdk";

const client = new AnthropicBedrock({
  apiKey: "your-bearer-token",
  awsRegion: "us-west-2"
});
```

For models numbered 4.6 or lower, install with `pip install -U "anthropic[bedrock]<2"` or `npm install @anthropic-ai/bedrock-sdk@0`, the last major versions before API version `2026-10-21`.